A research assistant that streams from Claude Sonnet 5.6 needs something brief on screen while the model works through a hard question. Streaming the summary of the reasoning won't cover that gap: on Claude Sonnet 5.6, as on Claude Opus 5.6, the Claude API delivers the summary once reasoning has finished. For a short line of status that appears while thinking is under way, the feature to reach for is thinking titles.